**Q: If Rakuten's agents work so much faster, what ends up holding the organization back?**

Human judgment became the new constraint. According to Anthropic's July 2026 article on Rakuten, the company's agents closed issues roughly 10x faster across every domain, but the number of tasks the organization took on kept rising. Adding more agents does not add judgment. The faster the agents ran, the more Rakuten's progress depended on a person closing the loop. This constraint surfaced once Rakuten was running agents in every function around the clock.